**From questions to a reusable recipe**

A finished setup in Fibery can be saved as a recipe so the next team can use it. Getting there starts with Claude asking questions about the team's process, followed by databases, workflows, views and automations filled with sample data for a trial run. Adjustments such as adding a priority field or grouping a board by stage come from simply asking. This flow is how the Fibery plugin's listing in the Claude marketplace presents the plugin.